An organization is identified twice on an Anthropic Compliance API Security posture activity, and the two identifiers end up in different places on an Open Cybersecurity Schema Framework (OCSF) 1.6.0 event. The UUID in `organization_uuid` becomes `metadata.tenant_uid`, whereas `organization_id` is kept as `unmapped.organization_id`. Two more fields describe the activity itself: its `id` is written to `metadata.uid` and its `type` to `metadata.event_code`. All four values pass through unchanged, whichever Security posture activity you are mapping.